A real estate listing writer runs its homepage on `app.example.com` and handles sign-in callbacks on `auth.example.com`. Its developer is about to move the homepage to `example.com`, because a homepage on one subdomain doesn't cover a callback on a sibling subdomain. Anthropic invoices her company for its Claude API usage.

The move is unnecessary for publishing this app. It uses Linked billing in the Claude Platform OAuth beta, where the callback address is called a redirect URI. The publishing rule that ties redirect URIs to the homepage's domain, or to domains the organization has proven, doesn't apply when the organization has invoiced billing, meaning it is invoiced and doesn't buy prepaid credits. She can leave both hosts where they are, prove no domain, and publish from the Claude Console once client authentication is set up.